**Briefing: what the owner decides in call-list**

In Anthropic's Small Business plugin, the `call-list` skill prepares a day of calls to leads but leaves several decisions with the business owner. Three of them are written as approval gates: Claude is never to send emails automatically, never to create calendar blocks without owner confirmation, and never to update HubSpot deal stages automatically.

*Email.* When a lead has an unanswered email older than 3 days, the skill drafts a brief follow-up as a "Re:" reply to the thread. One sentence refers to the prior conversation and a second gives a clear next step or question. The draft is presented for approval only.

*Calendar.* Every lead on the list is offered a 20-minute block on the target date. The proposed entries appear first, and events are created only after the owner confirms which calls to block.

*Spending.* A connected Apollo or Clay can enrich leads that have no company on file by supplying company fit, and that enrichment is metered. The scoring skill, `lead-triage`, asks once about the credit cost, and `call-list` has Claude relay the question instead of answering it. An owner who declines gets flat company fit for those leads, as also happens if the connector is unreachable, and the output has to disclose this instead of calling the order fit-ranked.

*New tools.* The gates extend to tools added later. For a tool that isn't connected or listed, the skill offers `build-connector`, which looks in the connector directory first, falls back to Zapier, and never hand-builds against a raw API.